**Q: My understanding is that the binder-gauntlet checks are a report card written after the final miniprotein panel is picked. Is that right?**

That isn't the intended use. Anthropic's Binder Gauntlet guide (anthropics/life-sciences) wants the checks to alter selections while the design run is under way, and its design brief tells Claude to use the skill "at every selection round, not just at the end". The guide offers two examples of a check changing a selection. In one, Claude might drop a candidate because it has a deamidation site in the interface. In the other, Claude might redesign a candidate that has a hydrophobic free face. When you read the session transcript, look for decisions like these, as opposed to checks that were only written up once the panel was chosen.